**Q: We want to move our app to another language and rework the architecture in the same pass. The Claude Code Migration Kit should work unchanged for that, right?**

No. The Claude Code Migration Kit, a set of prompts, templates and scripts for large language migrations with Claude Code, defaults to structure-preserving migrations. That term means the same architecture and the same data structures, expressed in a new language. The kit picks that default because it is the case where the process is mechanical enough to template.

If you redesign while you migrate, parts of the kit change and one part becomes invalid. The README tells teams in that position to read its "If you're redesigning" guidance first.